Just before each call to the Claude API, a Go helper in a pottery studio's class-booking bot has to correct a value buried two levels inside a request object that can take several forms. The current code first works out which form it has, then repeats the same edit in every branch.

In the Anthropic Go SDK, such an object is a request union: a struct with one `Of`-prefixed field per variant, only one of them non-zero. Methods on the union struct reach its subproperties and return a pointer to the value, if present. They chain, and writing through the pointer changes the nested field. With `animal`, an example `AnimalUnionParam` that has `OfCat` and `OfDog` variants:

```go
if address := animal.GetOwner().GetAddress(); address != nil {
	address.ZipCode = 94304
}
```

The nil check stays, because the value may not be present.